# Lab: attach a bucket to a single workspace

**Goal:** use the Admin API and the Python SDK to attach an activated Google Cloud Storage bucket under Enterprise Frontier Safeguards (EFS, in beta). The first successful attach can't be reversed by deleting the External Storage, which is Anthropic's record of the bucket, so use a credential from the intended organization.

**Prepare.** Find out whether the workspace is on Legacy Zero Data Retention (ZDR), because the attach moves such a workspace to EFS. If the workspace will get a customer-managed key, pick one other than the bucket's own key, and remember that attaching it is permanent.

**Run,** with your own IDs:

```python
client = anthropic.Anthropic()

settings = {
    "safeguards_storage": {
        "type": "external",
        "external_storage_id": "estrg_01SDCCSbTxrXDpWc1phhtcfK",
    },
    "human_review": {"type": "disabled"},
}

workspace = client.beta.organization.workspaces.update(
    "wrkspc_01AbCdEfGhJkLmNpQrStUvWx",
    inference_data_privacy=settings,
    betas=["efs-2026-10-01"],
)
```

In Java or PHP the setting is `inferenceDataPrivacy`. In C# or Go it's `InferenceDataPrivacy`.

**Interpret.**

- *Success:* the External Storage becomes `active`. Data may not be arriving yet, as the attach isn't immediate.
- *A `message` that the workspace can't move to your own storage:* create a workspace with the bucket already attached.
- *`storage_not_attachable`:* activate the bucket or correct `external_storage_id` so that it names External Storage in your organization, then resend. Any other stated reason goes to your Anthropic account team.
- *`storage_profile_mismatch`:* bucket and workspace must share a user profile or both lack one. Follow the `message`.
- *`storage_verification_failed`:* work through `error.details.failed_checks`. Contact the account team before registering another bucket, or before connecting another after a refused Claude Console save.

**Console variant.** On Claude Models on Google Cloud (Anthropic managed), a Legacy ZDR organization creates a new workspace and selects the **Enterprise Frontier Safeguards** card and bucket there. It consults the account team beforehand, since Sealed Safety Data might go to Anthropic-managed storage at first.